**A cleared system message: invisible, free, still checked**

A cleared message is a Claude API system message sent with `clear_at` (beta `mid-conversation-system-clear-at-2026-08-21`) whose turn has passed. It renders nothing and adds no input tokens. On models with preserved thinking, including Claude Fable 5.2, Claude Mythos 5.2 and Claude Haiku 5.5, it nevertheless remains in the record that later `thinking` blocks are verified against. Each earlier copy therefore stays at its original position, byte for byte, in all later requests.

```json
{"role": "system", "clear_at": "next_user_message", "content": "..."}
```